The chat panel of the Claude VS Code extension accepts a question like "why did my build fail?" without the error text attached. Since the update that Anthropic announced on December 13, 2026, Claude can be asked about recent commands from the integrated terminal and their output, so the user can skip copying the error into the prompt. Third-party providers and setups with telemetry turned off are among those where this is unavailable.